A contractor finishing a parts-lookup assistant for a farm equipment dealer is writing his handover notes. The assistant splits large supplier price lists among many helper agents. His draft attaches the note on data handling only to the calls that carry conversations, on the guess that the setup calls fall under other terms.

The assistant uses dynamic workflows in Claude Managed Agents (beta, header `managed-agents-2026-04-01`), where an agent writes a program that runs many agents and combines their output. The Managed Agents data-handling status has two parts: not eligible for HIPAA, and not eligible for zero data retention (ZDR) except for self-hosted Managed Agents under Legacy ZDR. It applies to three endpoints:

```
/v1/agents
/v1/sessions
/v1/environments
```

His draft covered `/v1/sessions` alone. He extends the same note to `/v1/agents` and `/v1/environments`, and adds that session transcripts persist until you delete them.